# Where Claude Agent SDK examples live

Example material for the Claude Agent SDK, Anthropic's SDK for building agents, comes in two forms that are kept in two places. Complete, runnable applications are stored in a GitHub repository named `claude-agent-sdk-demos`, at `https://github.com/anthropics/claude-agent-sdk-demos`. Guided Python recipes are published in the Claude Cookbook.

## The demo repository

Each application in `claude-agent-sdk-demos` is a demo intended for local development. The collection covers a range of designs, from an email client at one end to a multi-agent research system at the other. The intended way to use it is to compare the demos with the project at hand and clone the one with a matching shape. A developer planning a system in which several agents carry out research, for example, would clone the multi-agent research demo and not the email client.

## The Cookbook

Within the Claude Cookbook, the Agent SDK has a series of its own. A recipe in this series is a Python notebook, and the recipes form a sequence. The sequence opens with a simple research agent and advances to sophisticated multi-agent systems.

The Agent SDK series is only one part of the Cookbook. The full Claude Cookbook holds recipes across Claude products, so it is also the place to look when a question concerns something other than the Agent SDK.

## Telling the two apart

The repository suits someone who wants a whole application to clone and run locally. The Cookbook's Agent SDK series suits someone who works in Python and wants to be guided through the concepts one notebook at a time. Multi-agent work appears in both: as a demo application in the repository, and as the advanced end of the notebook series.